An open-source maintainer, Kenji, wrote a careful description and homepage link in his plugin's `.claude-plugin/plugin.json`. A friend browsing the marketplace in Claude Code says none of it appears until the plugin is installed.

The reason is the source type of the plugin's entry in `marketplace.json`. Before install, Claude Code can read `plugin.json` only for entries with a relative-path source such as `./plugins/linter`, because those files sit inside the marketplace itself. Kenji's entry uses a `github` source, and for that or any other non-relative type, users see just the entry's own fields until they install. He can set the display fields on the entry:

```json
{
  "name": "linter",
  "source": { "source": "github", "repo": "your-org/linter" },
  "description": "Lints commit messages"
}
```

That entry value also stays visible after install, even if `plugin.json` says something different.